**A web page's form POST is refused in Claude Tag**

Claude may open a web page that itself sends a `POST` with a form body, which is refused when the Google Cloud identity has **Block requests that mint new credentials** selected. Provided the identity isn't needed on that host, a Claude Tag admin can allow the host without a credential. The risk lies with shared hosts: where paths don't name the organization's own bucket or project, data could go from Claude to other Google customers' projects, and no path pattern closes that gap.